**Design note: strict about senders, tolerant of content**

An AI security server for Inference hooks (Claude Enterprise organizations only) receives signed frames from Anthropic and returns verdicts. Its design separates authenticating the caller from interpreting the frame.

**Caller.** The network layer admits `160.79.104.0/21` and `153.61.216.0/21`, which belong to Anthropic's outbound ranges. The inbound ranges are the wrong list, as they miss some of these addresses. Signatures are still verified on every request, because those blocks also carry Anthropic traffic unrelated to Inference hooks.

**Ignored content.** The protocol grows over time, so the parser reads what it knows and passes over the rest: extra fields anywhere, extra `metadata` keys, a new `source.application`, content blocks or labels with a `type` it has not seen, and messages in roles beyond `user` and `assistant`. An unrecognized block type or field is never grounds for rejection. Tool arguments inside `input` are scanned in full, since they are not protocol fields.

**Substituted values.** A new `source.client` becomes `null`, and so does an unfamiliar `reason`. When a `sensitivity_labels` object has an unknown `type`, it is read as `not_checked`; a `content` object in that situation is read as `not_sent`.

**Partial objects.** The `type` field selects the variant of `actor`. Only `"user"` exists in current traffic, and for a later variant, as for an unrecognized label, `type` is the one field certain to be present.

**New events.** A frame whose top-level `type` is unknown cannot simply be skipped, because the request is waiting on a verdict. The server replies with HTTP 200 and `{"action": "allow"}`. An error status would be a webhook failure, and sustained failures trip the circuit breaker that stops enforcement.